Seeing `[agent token removed]` in an MCP answer means that a self-hosted Claude Managed Agents server caught the MCP server repeating the agent token, the signed JWT naming the agent. With `auth` and with `agent_token_header` alike, the server withholds that token from the model and from the worker that runs shell and file tools. The replacement covers a simple echo only. If the MCP server splits the token or encodes it differently in a tool result, the model reads it, as can anyone able to read the session's events, including the worker.